Word-of-the-day cards in a language-learning app need a one-line definition, and the developer is tired of waiting while Claude reasons before it writes six words. The same app also builds multi-week study plans.

Claude Platform's Messages API can turn off thinking, the reasoning that Claude does before it answers. On a model that allows it, such as Claude Haiku 5.5, the request is then answered with no reasoning first. That saves time and tokens on short, routine work like the definitions. It lowers quality on tasks with several steps, so the study plans should keep thinking on.

Two cautions come before the switch. Many models don't allow it at all; Claude Sonnet 5.6, for example, always thinks. Lowering the effort setting is also the better first step, so the developer tries `low` effort on the definitions and measures the result before changing `thinking.type`.